Plan, model provider, and organization policy are among the conditions that matter in addition to how a Claude Code session is signed in. A session with a valid claude.ai login, obtained through `/login` and the **Claude account with subscription** option, has met one requirement, and the others remain separate things to check. Together these conditions determine the availability of Claude Code artifacts.